**Q: My manager asked me to "get TTFT down" on our Claude API product. That just means the first token, doesn't it?**

It might not, because the abbreviation is used two ways. In one sense, TTFT (time to first token) ends at the first token of any kind, thinking included. Many people instead use it for the first output after thinking, a measure more precisely called time to first visible output. When the model thinks first, the two can be many seconds apart.

Your application's timing code or logs will settle which one is being tracked. A timer that stops on the first token of any kind measures the first sense. A timer that stops on the first text or the start of a tool call measures the second.